Two values, "admin" and "developer", are available for the org-level role of a service account in an Anthropic organization. A service account is a named non-human identity, and a Terraform configuration can find out which of the two roles one holds. The Anthropic Terraform provider reports it as a read-only String on the `anthropic_service_account` data source, in the attribute called `organization_role`.